**A zoomed crop is billed as image input**

Zooming in on a small price label sends an image back to Claude, and that image is billed as image input, just like a full screenshot. Reading the same page as text isn't free either: page text, accessibility trees, and console or network entries all add tokens when returned. On top of these results, each request carries a separate overhead for declaring the toolset. Both parts fall under standard tool use pricing, which is how the browser use tool, `browser_toolset_20260801`, is charged.